A new assistant professor in cell biology is sketching the first years of his lab. Every project on his whiteboard would answer exactly one question, and he wonders whether he could aim at something that other people would keep using.

Intuition Pump #6 in the scientific-problem-selection skill of Anthropic's Bio-Research plugin addresses that wish. Intuition pumps are the skill's systematic prompts for generating ideas, and this one, "Create a Technology Platform," asks: "Instead of answering one question, could you build a platform that enables many questions?" It gives three examples of such platforms. One is antibodies for intracellular targets, not just extracellular ones. Another is AI that predicts the perturbations needed to reach desired cell states. The third is universal genome delivery vehicles. To apply the pump, the professor answers its prompt: "What platform would transform how your field asks questions?"